**What can cut off billing for long-standing customers**

A real-estate listing writer wants only its customers' own tokens to be able to charge their accounts. Before changing the setting, the developer asks which studios and agencies would stop being billed.

The product uses Linked billing, the beta Claude Platform feature through which customers pay for Claude usage from their own Claude organization. The change in question is turning off operator-only authentication, which lets only customers' own access tokens bill.

Customers who approved only the deprecated scope `org:billing_attribution` are affected. They have no token of their own and are billed only as the app's operator service account. Billing them stops in two cases: when their connection ends, or when operator-only authentication is turned off.

To keep billing those customers after the change, the developer first gives them their own tokens, which involves having each one approve again with `billing:attribution offline_access`.